**Waits and timeouts in Claude for M365**

A timeout in Claude for M365 is what Claude reports when Office has not finished a step by the wait limit. It ends Claude's wait, but the step can still be running in Office. After a timeout, wait until Office responds, save, then ask for a smaller step. If Office stops responding while Claude is still waiting on a step, the right move is to wait, without clicking repeatedly.